**Order of updates for a launcher with its own Claude Code**

An organization whose corporate launcher runs a separate copy of Claude Code for Claude Desktop on 3P updates that copy first and lets devices update afterward. The order matters because Claude Desktop checks the copy against the version it passes, and that version can go up with any Claude Desktop update. To see the version for a given release, an administrator opens the Claude Desktop release notes and reads the `Bundled Claude Code version`.